In Claude Managed Agents, the TypeScript reference custom tool loop (the client loop that answers an agent's tool calls) handles calls side by side and retries event sends that fail. It raises the SDK's retry count on the beta sessions client, and its own `send` helper waits 10 seconds and tries again after a retryable API error.

```typescript
const sessions = client.withOptions({ maxRetries: 10 }).beta.sessions;
```